**Grading a skill that publishes an artifact**

If a skill in your Claude Code plugin ends by publishing an artifact, an eval case can't be scored on the published result. Only the work the skill does ahead of that step is available for grading. The limit exists because every run started with `claude plugin eval`, in Claude Code v2.1.269 and later, has the Artifact tool switched off.